The weekly-brief command of the partner-built Common Room plugin, in Anthropic's knowledge-work-plugins repository, ends by telling Claude to compile everything into a single weekly briefing. That briefing has a week overview followed by one section per meeting, with the meeting sections sorted by date. Each per-meeting section is to be kept tight and scannable, and the complete briefing should be readable in under 10 minutes.